**File checks don't send a frame for every upload (Inference hooks)**

File checks, a beta part of Inference hooks for Claude Enterprise, normally ask an AI security server for a verdict by sending a file frame. Three cases skip that step. Anthropic can refuse a file outright, for example one above the organization's size limit. It can let a file proceed, for example one that no file check covers. And if it has to send content but can't read the file, no frame goes out, and the organization's **Failure handling** setting decides the outcome.